**The setup link from my inbox lands on "Signed in as a different account". Did I break the activation?**

This message has a simple fix. Activating the Anthropic organization for Claude Models on Google Cloud (Anthropic managed) begins when you click **Activate** on the Claude page in the Google Cloud console and enter a contact email address. The setup link is sent to that address, and that is the address to continue with. When you see "Signed in as a different account", click **Log out and continue**, then use the contact address you entered. For example, if you typed a team address during activation, use the team address here, and not your personal one. You can then fill in the organization details and accept the terms.